The commit message for an eval built with `/claude-api build-eval` should name two things: the flow and the baseline score. The flow is the `<flow>` in the artifact path `.claude/hillclimb/<flow>/`. The baseline score is the number from the full baseline run of the eval against the model the user cares about. The workflow writes this message after staging the files and adding the `.gitignore` lines.